**Raw YUV file or PNG images: two ways to store Zoom frames**

The Zoom plugin for Claude includes a guide to raw video capture with the Zoom Windows Meeting SDK, and that guide shows two ways to put a `YUVRawDataI420` frame on disk. Both begin with the frame's three I420 planes, Y for brightness and U and V for color, taken in that order.

| | Raw YUV file | PNG images |
|---|---|---|
| Tool | `std::ofstream` | OpenCV |
| Output | One file, `output.yuv` | One file per frame, `frame_<number>.png` |
| Color conversion | None | I420 to BGR |

The raw route opens `output.yuv` with `std::ios::binary | std::ios::app`. For each frame it writes `width * height` bytes of Y, followed by `ySize / 4` bytes of U and the same amount of V. For 1920x1080 frames, playback uses this command:

```bash
ffplay -f rawvideo -pixel_format yuv420p -video_size 1920x1080 -framerate 30 output.yuv
```

The PNG route assembles the planes in memory instead. It creates a `cv::Mat` that is one and a half times the frame's height, places Y at offset 0, U at `width * height` and V at `width * height * 5/4`, converts the result to BGR, and saves it with `cv::imwrite`:

```cpp
cv::Mat yuvImage(height + height/2, width, CV_8UC1);
memcpy(yuvImage.data, data->GetYBuffer(), width * height);
memcpy(yuvImage.data + width * height, data->GetUBuffer(), width * height / 4);
memcpy(yuvImage.data + width * height * 5/4, data->GetVBuffer(), width * height / 4);

cv::Mat bgrImage;
cv::cvtColor(yuvImage, bgrImage, cv::COLOR_YUV2BGR_I420);

std::string filename = "frame_" + std::to_string(frameNumber) + ".png";
cv::imwrite(filename, bgrImage);
```